A graduate student in economics uses Claude Sonnet 5 for some chats and Claude Fable 5 for others. He knows Claude Opus 5 was trained on data into May 2026 and has assumed that everything labeled "5" goes that far, so he plans to ask about a report published in March 2026.

His assumption does not hold. Claude Sonnet 5 and Claude Fable 5 were both trained on data up until January 2026, four months earlier than Claude Opus 5. January 2026 is their knowledge cutoff, meaning the end of the data they learned from. A March 2026 report lies past that line, so both models may be unaware of it and may not have accurate information. Switching from Claude Sonnet 5 to Claude Fable 5 would not help him, since the two share the same date.